Hive scales feed a beekeepers' advice app, written in Python on claude-opus-5-6. Its author wants to get hold of each weight reading that the lookup function produces before the reading is handed back to Claude, and has been wrapping every function by hand to do so.

The Python SDK's tool runner (beta), which runs tools when Claude calls them, has a method for this. `runner.generate_tool_call_response()` gives back the turn's tool results as a dict of the form `{"role": "user", "content": [...]}`. Call it inside the loop, only on turns whose `stop_reason` is `"tool_use"`, and test for `None` before touching it.

```python
for message in runner:
    tool_response = None
    if message.stop_reason == "tool_use":
        tool_response = runner.generate_tool_call_response()

    if tool_response is not None:
        for block in tool_response["content"]:
            print(block["type"])
```

If you change any block, pass the edited dict to `runner.append_messages(message, tool_response)`.